# Filling in three values files for a 0.14.0 cluster

Suppose a Kubernetes cluster runs self-hosted Claude Managed Agents 0.14.0 with one server values file and two sandbox values files. The `build` environment has agents that leave long processes running and uses the old egress default. The `research` environment uses the egress gateway. The server's Deployment is named `cma-onprem`. The table shows the edits that these old-release rules call for on the way to 0.20.0.

| File | Setting | Action |
| --- | --- | --- |
| Server values | `earlierNames` | `true` |
| Sandbox values, `build` | `egress.mode` | `publicInternet`, with `egress.clusterCIDRs` and `egress.cmaServer` |
| Sandbox values, `research` | `egress.mode` | `gateway`, with the server's Services named in the file |
| Both sandbox files | `sandbox.idleTimeout` | `30m` |

**What `helm upgrade` depends on.** From 0.15.0 or earlier, `earlierNames` is always required, and gateway mode fails unless the server's Services are named. From 0.14.0 or earlier, `egress.mode` must appear in every sandbox values file. The `publicInternet` combination keeps the old default.

**What running processes depend on.** Without the timeout change, an idle sandbox and its processes end after about 5 minutes. The value `30m` is the old default, and it goes in every sandbox values file.

**What server startup depends on.** Two further checks concern the server's settings. Delete `inference.attribution` or `CMA_INFERENCE__ATTRIBUTION` if either is present, and set `CMA_STORE__CREDENTIALS_ENCRYPTION_KEY`. A leftover attribution setting or a missing encryption key each keeps the server from starting.

All three copied files also need `release: 0.20.0` at the top level, or `helm upgrade` fails.